**MCP sampling and who pays for tokens**

Sampling, the Model Context Protocol (MCP) feature in which a server asks its connected client to call a language model like Claude for it, changes who is responsible for text generation. Both the responsibility and the cost move from the MCP server to the MCP client. Token usage from a sampling request is therefore paid by the client, and the server does not carry that expense.